At startup, Omar's Windows app for remote property tours grabs the object that controls the agent's camera, and the pointer comes back empty. He had placed that line at the top of his setup code, before configuring anything else.

The app runs on the Zoom Video SDK for Windows, where helpers are the objects that control the local user's own streams; `getVideoHelper()` returns the one for the camera. According to the Zoom plugin in Anthropic's knowledge-work-plugins repository, helpers must be fetched after the SDK is initialized. Called before `sdk->initialize(params)`, the getter returns `nullptr`.

```cpp
// WRONG - SDK not initialized
IZoomVideoSDKVideoHelper* helper = sdk->getVideoHelper();  // nullptr!
sdk->initialize(params);

// CORRECT
sdk->initialize(params);
IZoomVideoSDKVideoHelper* helper = sdk->getVideoHelper();  // Valid
```

Omar swaps the two lines, so initialization runs first and the helper he receives is valid.